**Comparison: the first and last items of the support-desk worklist**

The as-tool example plan for the support-desk app, in Anthropic's single-agent-loop-kit repository, lists four changes in a default order. The session on 2026-10-09 made only the last of them, because the person chose it as the one change ahead of the other three.

| | Item 1 | Item 4 |
| --- | --- | --- |
| Change | Merge `orders` and `shipping` into one subagent | Call `diagnostics` as a tool with a structured result |
| Share of traces | 56% | 12% |
| Default position | First | Last |
| State after the session | Not started | Done and kept |
| Variant (named, scored version) | None assigned | `v1`, compared with `baseline` |

Between them sat two folds, neither started. Item 2 folds `returns` (25% of traces) into a skill plus tools and, as the first fold, also turns the router into the main agent. Item 3 folds `account` (15%).

Item 1 carries a note about a shorter path. Since the two agents have just 60 and 80 tokens of prompt and read-only tools, the plan considers it fair to fold both at once with no merge beforehand. One eval run is saved, at the price of a step in which the main agent would have stayed unchanged, along with the safety that step gives.

Item 4 carries a record of what happened. Tasks t01 and t10 were rerun before the decision, 4 reps apiece, as `baseline-t01-t10` and `v1-t01-t10`. The person then decided to keep the change. At their request the old delegate route to `diagnostics` remained in the code, leaving the branch identical to what was scored at commit 52251d4, and it was not merged to `main`. The following change was to run as `v2` against `v1`.